**`filter=lfs` in `.gitattributes`**

`filter=lfs` is the text that reveals whether a marketplace repository keeps plugin files in Git Large File Storage (LFS). Claude Desktop on 3P installs placeholders for such files, so the plugin may not work. To check, go to the git host's website, open the branch or commit that you use for the marketplace, and look through the `.gitattributes` files for this string:

```text
filter=lfs
```